The same newsletter-summarizing script runs in two workspaces and never says where the model should run. In one workspace it is billed at standard rates, and in the other each call costs 1.1 times as much. The developer searches the code for a difference and finds none.

The difference lies in the workspace settings. On Claude Platform on AWS, the `inference_geo` request parameter, supported on Claude 4.6 and later models, chooses the inference geography. A request that omits it uses the workspace's `default_inference_geo` if one is configured, and `global` otherwise. A workspace whose default is US keeps inference within US data centers at a 1.1x pricing multiplier, while a workspace with no default falls back to `global` at standard pricing.

Both workspace-level controls, `allowed_inference_geos` and `default_inference_geo`, are available on Claude Platform on AWS. The developer should compare them across the two workspaces.